**Q: We enabled a marketplace plugin by id in managed settings, so Claude Code treats it as our organization's plugin now, doesn't it?**

It doesn't, for its hooks or its environment writes. According to the README for Claude Code's sec-default mod, a plugin counts as one that managed settings install only when it is read in place from a folder those settings name. A plugin the settings merely enable by id gets loaded from a copy on the person's machine, either a marketplace download or the person's own folder under that id. That copy is not treated as the organization's, neither for its hooks nor for its writes.